**With Claude Opus 5.6, is the answer in `content[0]` or `content[1]`? It seems to move around.**

Either one is possible, so don't index by position. When thinking is on, a Messages API response can put `thinking` content blocks ahead of its `text` blocks. Claude Opus 5.6 always uses adaptive thinking, in which Claude can skip thinking for a request that doesn't need it. That response has no `thinking` block at all, so the text shifts forward.

Pick blocks by their `type` field. In Python:

```python
import anthropic

message = anthropic.Anthropic().messages.create(
    model="claude-opus-5-6",
    max_tokens=16000,
    messages=[{"role": "user", "content": "Hello, Claude"}],
)
print(next(block.text for block in message.content if block.type == "text"))
```

This prints the first text block whether or not a `thinking` block came before it.